For developers, MCP (Model Context Protocol) reduces development time and complexity. The benefit applies in two situations: when a developer is building an AI application or agent, and when a developer is integrating with one. MCP is an open-source standard that provides a standardized way to connect AI applications to external systems such as data sources, tools and workflows.